For an internal dashboard, a frontend developer named Aurélie keeps a hand-typed spreadsheet of which outside systems may reach Anthropic, and it keeps drifting out of date. She would like to fill each row from live data and needs to know which columns are available.

For each rule ID she has, the Claude API's Get Federation Rule endpoint, `GET /v1/organizations/federation_rules/{federation_rule_id}`, returns the federation rule, an authorization rule binding an external OIDC identity to Anthropic. Its `type` is `"federation_rule"`. The object includes `id`, `name` and `description`; `issuer_id` and `issuer_name`; `match`, `target` and `attributes`; `oauth_scope` and `token_lifetime_seconds`; and `workspace_id`, `workspace_ids` and `applies_to_all_workspaces`. An excerpt looks like this:

```json
{
  "id": "fdrl_01SDCCSbTxrXDpWc1phhtcfK",
  "name": "prod-deploy-pipeline",
  "type": "federation_rule",
  "applies_to_all_workspaces": true
}
```

The call requires an `org:admin` OAuth access token; Admin API keys are not accepted.